"Set up the team, then grant it permissions in a second request" is the plan on a whiteboard at a seed-catalog company, where a developer is automating new Claude Enterprise teams for each growing region.

The first step fits the Admin API. `POST /v1/organizations/rbac_groups`, sent with a `write:rbac_groups` key, accepts a `name` of 1–255 characters, so an empty string is too short. The result is a `direct` group, the type an enterprise creates itself, with no members and no roles:

```json
{
  "type": "rbac_group",
  "id": "rbac_group_01UvWxYzAbCdEfGhIjKlMn",
  "name": "Northern Region",
  "source_type": "direct",
  "role_ids": [],
  "created_at": "2026-07-09T18:00:00Z",
  "updated_at": "2026-07-09T18:00:00Z"
}
```

The second step cannot go through the update endpoint. `POST /v1/organizations/rbac_groups/{rbac_group_id}` changes `name` and nothing else, which means it will not attach roles to the group.